`shared/managed-agents-quickstarts/` is the directory of the `claude-api` skill that holds the quickstart templates for Claude Managed Agents. The file stem of each template, meaning its file name without the extension, is a quickstart name that `/claude-api managed-agents-onboard` accepts. One of these names is `deep-researcher`, used like this:

```
/claude-api managed-agents-onboard deep-researcher
```